# Launch checklist: configuration for a Managed Agents webhook receiver

Before a Claude Managed Agents webhook receiver takes traffic, five settings need to be right. A webhook here is a signed POST that Anthropic sends to your server when session or vault state changes.

1. **Console access is arranged.** Endpoints are created by hand in the Console at Manage -> Webhooks. No endpoint-management API exists yet, so this step cannot be scripted and needs a named owner.

2. **The URL meets all three conditions.** It uses HTTPS, it is served on port 443, and its hostname is publicly resolvable. An address on port 8443 or a name known only inside your network falls outside these rules.

3. **The event types match the handler.** Subscriptions are made per `data.type`, and an endpoint is sent only the types it has subscribed to. If your code has a branch for `vault_credential.refresh_failed`, that type must be among the subscriptions, or the branch never runs.

4. **The signing secret was saved at creation.** It is 32 bytes, begins with `whsec_`, and is displayed a single time, when the endpoint is created. Have a place to store it ready before you start. The same Console page supports rotating the secret.

5. **The secret is in the server's environment.** Set `ANTHROPIC_WEBHOOK_SIGNING_KEY` to the `whsec_` value. The verification method `client.beta.webhooks.unwrap()` reads it from there, which means the Anthropic Python SDK client is built without arguments:

```python
import anthropic

client = anthropic.Anthropic()  # reads ANTHROPIC_WEBHOOK_SIGNING_KEY from env
```

Check the variable in every environment where the receiver process runs.